# An engineer's work log: closing out `acme-claude-retention`

This log follows the retirement of a Google Cloud bucket that served as customer-owned storage for Enterprise Frontier Safeguards (EFS, in beta).

**Entry 1.** One workspace has two open Safety Cases. Left its storage settings alone. The reviewers respond first and we wait for the cases to close; if the bucket is changed or removed before that, Anthropic might not read the response files.

**Entry 2.** Both cases closed. Took every workspace off the bucket.

**Entry 3.** Sent test requests containing no sensitive data from each workspace, then listed `slab/`, where Sealed Safety Data arrives:

```bash
gcloud storage ls --recursive --long gs://acme-claude-retention/8a3f2c1e-5b7d-4e9a-a1c6-2f4e8d0b7c35/safeguards-data/slab/
```

New objects appeared. Will repeat.

**Entry 4.** Repeated the requests and the listing until nothing new arrived. Stopped the pipeline that applies the setup file and wrote to the Anthropic account team.

**Entry 5.** A teammate asked whether disabling the bucket's key would cut Anthropic off. It would not: the accounts can still list and delete. The grants themselves have to go, and not before the account team answers.

**Entry 6.** The account team confirmed that Anthropic has stopped using the bucket. Built a `terraform destroy` limited to Anthropic's grants, with these targets:

- `-target=google_storage_bucket_iam_member.object`
- `-target=google_storage_bucket_iam_member.list`
- `-target=google_storage_bucket_iam_member.bucket`
- `-target=google_storage_bucket_iam_member.review_object`
- `-target=google_storage_bucket_iam_member.review_bucket`

Copied the `-var` values for `project_id`, `project_number`, `organization_id`, `bucket_name` and `region` from our last apply.

**Entry 7.** Read the plan against the required result: nothing added, nothing changed, and only `google_storage_bucket_iam_member` resources destroyed. It matched, so I approved it.